**`/deploy-checklist` with source control and CI/CD connectors**

The `/deploy-checklist` skill, from the Engineering plugin in Anthropic's knowledge-work-plugins repository, gives Claude extra instructions that depend on which tools are connected. If a source control connector (placeholder `~~source control`) is available, Claude is told to pull the release diff and list of changes, and to verify that all pull requests (PRs) are approved and merged. If a CI/CD connector (placeholder `~~CI/CD`) is available, Claude is told to check build and test status automatically and to verify that the pipeline is green before deploy.